**Is `anthropic-ai/sdk` the only Composer package for OpenTelemetry tracing in PHP?**

*I was going to require that one and call it done. The app has no tracing library so far.*

No. The install command for the Anthropic PHP SDK names two packages, the SDK and Guzzle with the `^7` constraint:

```bash
composer require "anthropic-ai/sdk" "guzzlehttp/guzzle:^7"
```

On top of that, an application that doesn't use the OpenTelemetry SDK yet has to install it with a console exporter, which prints spans:

```bash
composer require open-telemetry/sdk
```

Your app has no tracing library, so run both. A PHP application that already uses the OpenTelemetry SDK needs only the first command. The package name for OpenTelemetry has a hyphen: `open-telemetry/sdk`.